**When two effort settings finish close together**

Suppose one Claude API effort setting passes one or two more tasks than another, or its mean cost is a few cents lower, and each was run only once. Gaps that small do not establish a winner, since single runs vary by about that much. To settle the question, run the sample again at the settings still competing, with the extra spend made clear up front. These reruns are the repeat trials of an effort sweep.